**We pay for Claude Fable 5.1 at `high` on large code sweeps because it has to beat Opus. Does it?**

Not measurably, in Anthropic's internal defect-search benchmark, which hides 130 defects in about 22 million tokens of Python and runs on Claude Managed Agents. With both models working alone at `high` effort, ten runs each in October and November 2026, Claude Fable 5.1 had a mean F1 of 0.847 and Claude Opus 5.5 had 0.850.

Claude Fable 5.1 came out 0.3 points lower, and the 95% interval ran from 1.5 lower to 1.0 higher, so neither model can be called ahead. The prices were far apart: $716 USD per run on Claude Fable 5.1 and $236 USD on Claude Opus 5.5.